**Recording grade level and aspect of rigor**

Conceptual, Procedural, Application and Mixed are the four values available for labeling a math check's aspect of rigor in Anthropic's `k12-check-for-understanding` skill. Whichever one applies goes in the `Rigor` row of the check's meta block, its six labeled rows of descriptive information. The row just above it answers a different question, namely which grade the items were written for, and that row is named `Grade`. Both definitions are in `references/math.md` within the `k12-teacher-skills` GitHub repository.